Aiko is building a photo gallery for a phone app from a static mockup. The image shows her where the thumbnails sit, but not what happens when someone taps one, holds a finger on it or drags sideways.

The `design-handoff` skill calls this missing material interaction specifications. The skill is in the design plugin of Anthropic's GitHub repository anthropics/knowledge-work-plugins, and it has Claude write developer handoff documentation from a design. According to the skill, interaction specifications cover four things:

- Click/tap behavior
- Hover states
- Transitions and animations, with duration and easing
- Gesture support: swipe, pinch and long-press

Aiko's three questions map onto tap behavior, long-press and swipe. The reason to write them down is the skill's principle "Don't assume": if something is not specified, the developer will guess.